**Q: Surely the Claude Messages API only allows `user` and `assistant` roles in `messages`? I assumed a late rule change meant rewriting the system prompt.**

A: On models that support it, `messages` can also hold a system message. Add an entry with `"role": "system"` directly after a user turn, and keep it in that position in every later request:

```python
messages = [
    {"role": "user", "content": "Suggest a hiking route."},
    {"role": "assistant", "content": "Try the ridge loop."},
    {"role": "user", "content": "How long is it?"},
    {"role": "system", "content": "Give distances in kilometres from now on."},
]
```

This is called a mid-conversation system message. It carries the same authority as the top-level `system` field, so it isn't a weaker hint. Adding one also leaves the prompt cache valid for everything that precedes it. Not every model accepts these messages, so confirm that yours is supported first.